**"You don't have permission to invite people to this channel"**

This Slack message can appear when you try to add Claude to a channel for Claude Tag. It means the channel or the workspace limits who can add people. To add Claude another way, open **Channel details** → **Agents & apps** in Slack, select **Add**, and pick **Claude**. Some Slack versions label that area **Integrations**. You can also ask someone who is able to add people to the channel to add Claude for you.